A language-exchange app has decided that its conversation-partner agent no longer needs any of its delegation setup. The Ruby backend tried leaving the setting out of its update call, and nothing changed, since Claude Managed Agents (beta) preserves omitted fields.

The setup lives in the agent's `multiagent` block, and removing the whole block takes an explicit null: `"multiagent": null` in the update request. Each SDK spells it differently:

- Ruby: `multiagent: nil`
- Python: `multiagent=None`
- TypeScript: `multiagent: null`
- C#: `Multiagent = null`
- Java: `.multiagent(Optional.empty())`
- Go: `Multiagent: param.NullStruct[anthropic.BetaManagedAgentsMultiagentParamsUnion]()`
- PHP: `requestOptions: ['extraBodyParams' => ['multiagent' => null]]`
- Rust: `.multiagent(Nullable::Null)`

The Ruby developer passes `multiagent: nil`. A null placed on one setting inside the block does something narrower: it resets only that setting to its default.